**I'm new to this. If I add Tinyphone to Claude, what can I actually ask Claude to do with my kids' iPhones?**

The Tinyphone plugin listing in the Claude marketplace names two kinds of requests. First, you can ask Claude to see or change settings on any phone that Tinyphone manages: the phone's mode, its apps, its websites and its Apple settings. That covers both looking something up, such as which apps are on a phone, and making a change. Second, you can ask Claude to find a lost phone. Tinyphone itself is described as keeping only the apps you choose on a kid's or a parent's iPhone, and it needs Tinyphone for Mac on macOS 27.